**Q: I keep hand-editing my plugin's server URL whenever I go from my laptop to production. Surely there's a tidier way?**

There is: make the URL an environment variable. The plugin-dev toolkit's reference on MCP (Model Context Protocol) server types calls this conditional configuration and shows it for a Claude Code plugin's HTTP server:

```json
{
  "api": {
    "type": "http",
    "url": "${API_URL}",
    "headers": {
      "Authorization": "Bearer ${API_TOKEN}"
    }
  }
}
```

You then set `API_URL` differently in each environment. The example values are `API_URL=http://localhost:8080/mcp` for development and `API_URL=https://api.example.com/mcp` for production. The configuration file stays the same, and the variable's value selects which server the plugin reaches.